A ceramics seller wants her back-office assistant to fix product descriptions, adjust prices for a sale and prepare an advertising push. Her developer works from the anthropics/commerce-agents reference, which splits these jobs into three merchant flows that `/add-commerce-flow`, from the commerce-builder plugin, adds one at a time.

Descriptions belong to `catalog-listings`, which uses `search_listings`, `get_listing` and `stage_listing_update` and presents with `present_change_preview`.

Sale prices belong to `pricing-promotions`, with `get_pricing_context`, `stage_price_update` and `stage_promotion`.

The advertising push belongs to `marketing-campaigns`, with `get_campaign_performance`, `get_listing` and `stage_campaign`.

Both `pricing-promotions` and `marketing-campaigns` present with `present_change_preview` and `present_metrics`. All three flows include a `stage_*` tool, so whichever is added first also needs the backend's `apply_change` and `discard_change`, the guardrails and the approval surface.